**What a Claude voice conversation can draw on**

Voice mode is the feature of the Claude apps (Claude Mobile, Claude Desktop, and the web) in which a person speaks to Claude and hears a spoken reply. A voice conversation shares much with text chat, with a few differences.

*Models.* The model selector stays usable while voice mode is on, so a tap or click switches models in the middle of a conversation. The selector offers a model, such as Sonnet, Opus, or Haiku, without asking for a specific generation. The models on offer follow the person's plan. Claude Fable is not currently available in voice mode.

*Effort.* The effort level in voice mode does not have to match the one picked in text chat. When effort is shown in the model selector during voice mode, that is where to adjust it.

*Context.* One conversation can move between typing and speaking, and everything said earlier carries over. Someone who began at the keyboard can continue hands-free, and someone who is talking can drop back to text to enter something exact, such as a URL or a piece of code.

*Tools.* Connected tools such as Gmail, Google Calendar, Google Docs, and Slack are available by voice and work as they do in text chat, under the same plan rules. The Free plan allows one connected tool, and paid plans allow more. Typical spoken requests are catching up on email, checking the calendar before a meeting, and summarizing a thread. Two limits apply: voice mode cannot show every result on screen, and a request that uses several tools at once can add a short delay.